**Expired, unreadable or missing MCP credentials in Claude Code**

Credential trouble with an MCP (Model Context Protocol) server counts as an authentication error in Claude Code. If the token has expired, the message is `MCP server "<name>" requires re-authorization (token expired)`. If saved credentials were unreadable and nothing was run, it is `Couldn't read the stored credentials for MCP server "<name>", so the request didn't run`. If the request left without them, it is `A request to MCP server "<name>" was sent without your stored credentials`.